**Can the main Claude Code conversation take on the setup of one particular agent, and can I swap that for a single session without editing my settings?**

Yes on both counts, starting with Claude Code 2.0.59. That release introduced the `agent` setting, which configures the main thread with three things taken from a specific agent: its system prompt, its tool restrictions and its model. It also introduced the `--agent` CLI flag. Passing `--agent` overrides the `agent` setting for the current session, which makes the flag the option for a one-session change while the setting holds your configured choice.